**Q: New here. What should I avoid touching in our employee org while the EFS link is pending?**

I've been handed the organization our staff use for Claude and told "don't break the link." What would actually break it?

**A:** Three actions can block the link between your internal organization (the staff one) and the organization that carries your customers' traffic. Until the link is made:

- Don't use the internal organization to open the Verification Portal at https://portal.anthropic.com.
- Don't use it to accept terms.
- Don't request zero data retention (ZDR) for it.

Any one of them is a risk by itself. The linking for Enterprise Frontier Safeguards (EFS, in beta) begins in the portal with the customer-traffic organization selected instead.